# Review comments on a Go agent's move to SDK v2

The pull request upgrades an agent to v2 of the Claude API Go SDK, which sends API version `2026-10-21`. There, `MessageParam` and `BetaMessageParam` are unions whose `OfUser`, `OfAssistant` or `OfSystem` field points to a role-specific struct. Some v1 code remains:

```go
reply := anthropic.MessageParam{
	Role:    anthropic.MessageParamRoleAssistant,
	Content: blocks,
}
rule := anthropic.NewBetaTextBlock("Be brief.") // passed to NewBetaSystemMessage

duplicate := message
duplicate.OfUser.Content = trimmed
```

**On `reply`:** name the role's type and drop `Role`, which each type marshals by itself.

```go
reply := anthropic.MessageParam{OfAssistant: &anthropic.AssistantMessageParam{
	Content: blocks,
}}
```

**On `rule`:** `NewBetaSystemMessage` takes `BetaSystemMessageParamContentUnion` blocks, which can be `text`, `tool_addition` or `tool_removal`. `BetaSystemMessageParam.Content` is a slice of them, while the non-beta `SystemMessageParam.Content` is a `[]TextBlockParam`.

```go
rule := anthropic.BetaSystemMessageParamContentUnion{
	OfText: &anthropic.BetaTextBlockParam{Text: "Be brief."},
}
```

**On `duplicate`:** this is a bug. Both variables point to one message, so `message` gets trimmed as well. The v1 line, which set `duplicate.Content`, altered only the copy. Construct a new `UserMessageParam` for the trimmed version.

**On the beta fields used elsewhere in the package:** `ClearAt` and `OutputConfig` left `BetaMessageParam` for `BetaSystemMessageParam`. The `BetaMessageParamClearAt` type and its constants are now named with the prefix `BetaSystemMessageParamClearAt`.

**On the `mcp.ToMessage` call:** v1 copied whatever role it received into the message. In v2, any role besides `user` or `assistant` produces an `*mcp.UnsupportedValueError`, so add handling for that case.